**Reading a session's name, ID, password and host (Zoom Video SDK for Linux)**

A session's name, ID, password and host can each be read with a dedicated call in the Zoom Video SDK for Linux. The matching methods are `getSessionName()`, `getSessionID()`, `getSessionPassword()` and `getSessionHost()`. According to the Zoom plugin's video-sdk skill, they belong to the object that the SDK singleton returns from `getSessionInfo()`, namely `IZoomVideoSDKSession`.

```cpp
IZoomVideoSDKSession* session = video_sdk_obj->getSessionInfo();
const char* sessionID = session->getSessionID();
const char* sessionHost = session->getSessionHost();
```